**Worked example: reading a sourced outside-processing line**

The bid-comparison reference file of the `supplier-quote-request` skill, part of the Claude for Manufacturing plugin, includes a sample of what that skill hands to the `quote-build` skill. The handoff happens for sourcing events that a quote triggered (`triggered_by.kind: quote`): the bid that the buyer awarded becomes a sourced outside-processing line. Claude is told to emit it beside the selection record, which documents the buyer's decision, and to use the shape the cost buildup reads:

```
Outside processing — EH-RFQ-0912 line 1, black oxide
  Supplier: Example Finishing (VEND-5120), approved, single source
  Unit price: 3.10 USD at 50; 2.20 USD at 200 — bid SRC-2026-10-14-PN-4471-B-BO/VEND-5120/1, received 2026-10-22
  Tooling: none stated as required · Lead time: 5 working days from receipt of parts
  Valid until: 2026-12-21 · Awarded by Dana Whitfield, 2026-10-27
```

Each row answers a different question.

1. The heading identifies the RFQ line (EH-RFQ-0912 line 1) and the process (black oxide).
2. The supplier row gives the name, the vendor ID VEND-5120, the approval status and the single-source flag.
3. Prices are stated per unit with their currency at each quantity break, 3.10 USD at 50 and 2.20 USD at 200. The bid reference and the date the bid was received follow.
4. Tooling comes next, then a lead time counted from a named event, here the receipt of parts.
5. The last row records how long the bid is valid, who awarded it and on what date.

From here `quote-build` takes over. It cites the line on the internal sheet, and the lead time, which in this sample is 5 working days from receipt of parts, is fed into the date check.